**Q: I expected each agent in my Claude Code dynamic workflow to drop a SUMMARY.md with its findings, so that the next stage could read it. Isn't that how agents pass results along?**

A: Findings take a different route. In a dynamic workflow, where a JavaScript orchestration script coordinates subagents, each agent hands back what it found as its return value. That return value is how results reach the script's variables. In the Claude Cookbook's fact-checking runs with the Python Agent SDK, an agent that tried to write a report-style file such as `SUMMARY.md` was told to return the content instead. This doesn't block file output in general: real work products, such as converted documents, code and data files, are written to disk normally.